Two binaries exist for a community theater's surtitle tool, and nobody likes maintaining both. One translates lines with Claude on show nights and records a trace of each call. The other is a near copy for rehearsals, with the tracing code cut out so that repeated run-throughs do not bury the records from performances.

The copy can be deleted. With the Anthropic Go SDK, OpenTelemetry is configured when each client is built, so one Go program can hold a traced client and an untraced one together:

```go
client := anthropic.NewClient(option.WithTracerProvider(provider))
quietClient := anthropic.NewClient(option.WithoutOpenTelemetry())
```

`option.WithTracerProvider(provider)` hands the first client the OpenTelemetry tracer provider, which produces spans, the timed records that make up a trace. `option.WithoutOpenTelemetry()` builds the second client without tracing. The tool picks `client` for a performance and `quietClient` for a rehearsal.